Sometimes the server responds to Claude Code's request for server-managed settings, yet not one of the returned settings passes validation. The user's next move is to contact the administrator, who corrects the settings on the server. Versions earlier than v2.1.282 described this situation as `server returned invalid settings`. From v2.1.282 on, the remote managed settings warning gives the cause as `no setting in the server response could be applied as written`.